**My JSON schema dict in `output_format` stopped working on `beta.messages.create()` after upgrading the `anthropic` Python SDK to 1.x. Where does it go now?**

Version 1.x removed the `output_format` parameter from `client.beta.messages.create()`. A raw JSON schema dict, which describes the structured output you want back, now goes under the `format` key of `output_config`. In this example `Order` is a Pydantic model that supplies the schema:

```python
# 0.x
client.beta.messages.create(..., output_format={"type": "json_schema", "schema": Order.model_json_schema()})

# 1.x
client.beta.messages.create(..., output_config={"format": {"type": "json_schema", "schema": Order.model_json_schema()}})
```

The dict itself stays the same and simply moves one level deeper. If the call already passes `output_config`, for example to set `effort`, add `format` to that existing dict.